**The command you allowed may read something different**

A shell command that reads a file can look safe when you review it and then run against changed contents, in another working directory, or with different environment variables. Other calls can make those changes while the command waits for you. What you signed off on was the call's input alone. That limit defines a confirmation for async tools, the script-driven tool calls of Claude Managed Agents (beta header `managed-agents-2026-04-01`).